**Q: `run_timestamp` versus `data_as_of` on a pulse day record: what's the difference?**

They date two different things. In the claude-for-manufacturing plugin's pulse day record, `run_timestamp` is when the record was computed. `data_as_of` is the newest source refresh that the figures rest on. Both fields are required, and both are timestamps that carry a zone. The contract's worked example shows the pair:

```yaml
run_timestamp: 2026-08-31T04:12:00-04:00
data_as_of: 2026-08-31T03:55:00-04:00
```

Here the record was computed at 04:12, from data last refreshed at 03:55. `data_as_of` can be null, but only when no source could be read.